The ClickUp connector links AI agents like Claude to a user's ClickUp workspace. Its listing in the Claude marketplace says that the connector "enables secure, real-time interaction" between those agents and the workspace. The listing also says that AI tools connect directly to ClickUp tasks, docs, Chat and more, and it gives AI-driven automation as the purpose of that connection.